A business analyst building a slide on coding agents in trading needed two numbers: how much faster the work went and how much of the code was usable. Anthropic's case study on Optiver, a trading firm using Claude Code, gives both as Optiver's own figures. Connecting to a new exchange takes about one week instead of four, according to Optiver, which is 4x faster and a 75% cut in time to market. About 90% of the agent-written connectivity code was ready for engineer review, and 10% needed cleanup. The 90% figure describes code ready to be reviewed by engineers. The time saved matters to Optiver because the firm can't quote on an exchange until it is connected.